**Worked Example: Registering the Redirect URL for the Asana Plugin**

Priya wants Claude Code to manage her Asana tasks through the Asana plugin, so she starts with an OAuth app. She opens the Asana developer console at `https://app.asana.com/0/my-apps`, creates a new app, and under **OAuth** adds the Redirect URL `http://localhost:8080/callback`, character for character. She then copies the Client ID and Client Secret.

The `localhost` address is deliberate. That URL is Claude Code's local OAuth callback: Claude Code runs on Priya's own machine and catches the authorization code on a local listener. The port in the URL has to equal the `--callback-port` value given when the server is added with `claude mcp add`, which in the standard setup is `--callback-port 8080`.

Suppose Priya registered the 8080 URL, passed a different number to `--callback-port`, and then met an `invalid_redirect_uri` error. She has two ways out. She can return to the standard pair, with the redirect URL exactly `http://localhost:8080/callback` and the callback port `8080`. She can also keep her chosen port and register `http://localhost:<PORT>/callback` in the Asana app, with her port number in place of `<PORT>`.

Once connected, Priya works in ordinary language. Requests that the plugin's README offers as examples include these:

- "list my Asana workspaces"
- "show my assigned tasks"
- "Create an Asana task in the Backend project titled 'Fix login bug' assigned to me."
- "What are my Asana tasks due this week?"
- "Search Asana for projects about onboarding."